The Analytics API is the programmatic route to a Claude organization's analytics, and it is available on Enterprise plans. Its coverage includes Claude Cowork: Cowork analytics are available there alongside the data for Chat and for Claude Code. An Enterprise team building its own reports can therefore pull Cowork figures from the same API that supplies its Chat and Claude Code numbers. Only the organization's Primary Owner can enable the Analytics API.